**Handoff memo: picking up the speed work on our Claude agent**

You are inheriting a project whose target is lower latency. You already know the eval hill-climb loop, where we apply one change, rerun the fixed eval and compare. Several of its habits do not carry over.

**The loop is not the first tool.** One change per round cannot show how changes behave together. Start with a latency search: measure model, `effort` and `thinking` jointly, take the best of those configurations, then try the remaining changes in combination on top of it. Keep using the hill-climb loop for its saved state throughout. Once the search has fixed the model and effort, use the loop to climb prompt-text changes.

**Quality has a different test.** The loop normally accepts quality that is "within noise of baseline". Here the bar that the owner set for the latency optimization governs, and the two tests coincide only if the owner gave no bar. The tasks that the latency optimization set aside and its final re-run remain in force.

**Timed runs follow stricter rules.**
- Interleave the configurations being compared.
- Measure from one fixed client over one fixed path.
- Pick a concurrency and hold it, rather than maxing it out.
- Complete three full passes for the configuration you keep, and three for the baseline you compare it against.

**Reporting.** A latency delta has to clear those noise rules. If it does not separate from noise, write "can't tell" in the update.